**Which redirect URI do I use for Sign in with Claude on CLI vs. mobile? Some of my CLI users are on SSH.**

The redirect URI is where `auth.claude.com` sends the browser with the one-time code, and in Sign in with Claude (beta) the choice depends on the kind of app. Desktop and CLI apps can use a local redirect URI. Over SSH, have the user forward that URI's port so the callback reaches the CLI.

A mobile app can use an HTTPS redirect URI of its own that opens the app. That URI might open in a browser instead. For that case, the server at the URI should throw away the code and redirect to an error page.